An answer to one of Claude's tool calls states three things: which call it belongs to, what the tool produced, and whether the outcome is an error. In a manual Go loop these are `block.ID` (the `tool_use_id`), the result string, and `false` for success. Answers are gathered in a `[]anthropic.ContentBlockParamUnion` and delivered together through `anthropic.NewUserMessage(toolResults...)`, one user turn for the lot. The Go SDK function that packs the three values into a `tool_result` block is `anthropic.NewToolResultBlock`.

```go
result := fmt.Sprintf("%d", in.A+in.B)
toolResults = append(toolResults,
    anthropic.NewToolResultBlock(block.ID, result, false))
```